**A sanity check before the final write**

In the Claude Cookbook's sales-proposal example of May 3, 2026, the coordinating agent needed its case-study picks and pricing framing checked before it produced the document. Its system prompt included the step "Before writing, consult your advisor to check the case-study picks and the pricing framing against the prospect's priorities." Claude Managed Agents (beta) handles such a check by presenting the conversation up to that point to another model and delivering that model's guidance back within the same turn. The coordinator triggers this by calling its advisor tool, backed by an `{"type": "advisor", "model": ...}` roster entry.